The pull request review crew in claude-quickstarts runs its agents' commands inside `bubblewrap` with no network and no key, but that does not hide the filesystem: commands can still read files that your user can read. For this reason its README says to run the crew on a machine or CI runner with no secrets in files.